**I assumed Claude Code searches my plugin's whole tag history for a release that works on a user's version. Does it?**

No, the search is limited. When a user's Claude Code version (v2.1.323 or later) is outside your newest release's `engines` range, Claude Code tries up to five tags, starting with the highest. Keep a compatible release among your five highest tags.

Two kinds of tags are skipped: pre-release versions, and tags at or above the version of the out-of-range release. The second rule is why you should increment `version` in `plugin.json` whenever you change the `engines` range. Otherwise the compatible release can share a version with the out-of-range one and be skipped.

This applies to `github`, `url`, `git-subdir`, and relative-path sources.